**Session died mid-turn. Running Claude Code in SDK mode. Do I have to resend the prompt?**

No. Set the environment variable `CLAUDE_CODE_RESUME_INTERRUPTED_TURN` to `1`, and Claude Code resumes automatically when the previous session stopped partway through a turn. The variable is used in SDK mode for this purpose: the model picks the work back up, and the SDK doesn't need to send the prompt a second time.

```bash
export CLAUDE_CODE_RESUME_INTERRUPTED_TURN=1
```

To switch the behavior off in SDK mode, you have two choices. Either unset the variable or give it the value `0`:

```bash
export CLAUDE_CODE_RESUME_INTERRUPTED_TURN=0
```